Diego wants to try some changes to a deployment plugin that everyone at his company uses. He copies it to a local folder, edits it, and starts Claude Code with the `--plugin-dir` flag pointed at his version. None of his edits show up, and he finds this message:

```
--plugin-dir copy of "<name>" ignored: your organization requires its own copy
```

Claude Code left his local version out because his organization requires its own copy of that plugin, and his copy still carries the same name.

He can load his version as well by giving it a different name. Diego opens the manifest in his copy and changes its `name` field. With the new name, Claude Code loads his `--plugin-dir` copy in addition to the one that the organization requires.